Programmatic tool calling inherits its retention behavior from the infrastructure beneath it. The Claude Platform feature, which has Claude invoke your tools from a script it writes, is built on code execution containers. Data in those containers, including execution artifacts and outputs, is retained for up to 30 days. That retention period is why the feature does not qualify for zero data retention (ZDR) on `/v1/messages` requests that use the `code_execution` tool.